**Q: A work item failed in our self-hosted sandbox. Which OpenTelemetry attributes tell me which session it was for and why it failed?**

Read the `anthropic.environment.work` span, which the `ant` CLI and the Anthropic SDK in Python, TypeScript, and Go emit once per work item. Three string attributes identify it:

- `anthropic.environment.id`: the environment ID
- `anthropic.environment.work.id`: the work item ID
- `anthropic.session.id`: the session that the work item belongs to

For the cause, check the string attribute `error.type`. If a request ended the handling, it repeats the `error.type` from the span of that failed request. Any other failure produces `client_error`. A value copied from a request therefore points you to the failed request's span for more detail.